Eleven separate bash calls stand between the finished research and the first line of HTML in an S&P Global earnings preview. Keeping them separate ensures each file is individually loaded and visible in the conversation, so a single combined command is not allowed. The calls cover ten data files and the derived-values file `calculations.csv`, beginning with this one:

```bash
cat /tmp/earnings-preview/company-info.txt
```

The requirement is the blocking prerequisite of Phase 7, "Generate the HTML Report", in the `earnings-preview-single` skill.